Checking whether a portfolio company is meeting its plan involves reading its monthly or quarterly financial package, pulling out the key performance indicators, marking where results differ from budget and presenting the outcome in a summary dashboard. Anthropic covers that sequence in a skill named portfolio-monitoring, which is found inside the valuation-reviewer agent plugin of the anthropics/financial-services repository on GitHub.